The campaign-plan skill in Anthropic's Marketing plugin lays out its campaign brief in ten numbered sections:

1. Campaign Overview
2. Target Audience
3. Key Messages
4. Channel Strategy
5. Content Calendar
6. Content Pieces Needed
7. Success Metrics
8. Budget Allocation
9. Risks and Mitigations
10. Next Steps

The eighth, Budget Allocation, carries a condition: it is included only if the user provided a budget.